**How do I send Claude Tag a catch-up request, and where does the answer show up?**

*New to this. Is there a special command or form for getting a recap from Claude in Slack?*

A Claude Tag catch-up prompt is a regular Slack message that mentions `@Claude`, and you can paste it in any channel Claude is in. For example:

```text
@Claude catch me up on this channel since Monday.
```

From there, Claude reads the history of the channel or thread. It posts its progress in the thread while it works, and the finished recap lands in that same thread, so that is the place to look for it. The one condition to remember is that Claude has to be in the channel where you paste the message.